Two toggles on a theater stage-management assistant, "no tools" and "no external connections", each work for some productions and fail with a 400 error for others. The requests look identical, which puzzles the developer.

The difference lies in what each agent already has. In Claude Managed Agents (beta), an `agent_with_overrides` request changes an agent's settings for one session, and two clearing checks look at the session's effective configuration, meaning inherited values combined with overrides.

First, `tools` can't be cleared while effective `skills` is non-empty, because skills require the `read` tool. `skills` can always be cleared, so emptying it removes that obstacle. Second, `mcp_servers` can't be cleared while effective `tools` still contains an `mcp_toolset` that references one of the agent's servers; overriding `tools` in the same request to drop those entries resolves it. Both checks apply whether the field is cleared with `null` or an empty array.